A Claude Office add-in manifest that points at an unenabled model deploys without errors and then fails silently at the first user message. Three kinds of evidence rule this out, one per connection path: a 200 status from a 1-token request to the organization's LLM gateway, a confirmed "Enabled" status for the model in Vertex AI, or a Bedrock test prompt that still answers 15 minutes after the first one. Claude, running the `/claude-for-msft-365-install:setup` wizard, is told not to move on to deployment until it has whichever of these matches the admin's path, and to record the verified model name in the setup log.